A theatre's costume-inventory tool reads its model name from a config file. The developer wants a startup check that rejects any model unable to return replies in the tool's fixed record layout, so he needs an allow-list.

The layout is sent as a raw JSON schema for Claude structured outputs: plain JSON in `output_config.format` that the response follows. Apart from the supported Claude 4-generation models, such as `claude-opus-4-8`, these IDs belong on his list:

- Fable: `claude-fable-5-2`, `claude-fable-5-1`, `claude-fable-5`
- Mythos: `claude-mythos-5-2`, `claude-mythos-5-1`, `claude-mythos-5`, `claude-mythos-preview`
- Opus: `claude-opus-5-6`, `claude-opus-5-5`, `claude-opus-5`
- Sonnet: `claude-sonnet-5-6`, `claude-sonnet-5-5`, `claude-sonnet-5`
- Haiku: `claude-haiku-5-5`

That makes fourteen entries, with `claude-haiku-5-5` the single Haiku model among them.